Replay Theater, a mod (a plugin with hooks) for Claude Code, records every file edit Claude makes while a turn runs. It watches three tool calls: Edit, Write and MultiEdit. For each edit it keeps the file and the text before and after the change. Its README says the mod only watches and never blocks, changes or delays an edit. Claude Code 2.1.280 has no MultiEdit tool, so that path exists for builds that have the tool and is untested.